**Quiz app returns A/B/C/D, and a separate feature writes long explanations. Can I cap both tightly with `max_tokens`?**

The quiz feature is the good candidate. In the Claude API, `max_tokens` is a hard ceiling on response length, and it's a blunt technique: when the limit is reached, the API cuts the response off, perhaps mid-sentence or mid-word, which might call for post-processing. It is usually most appropriate for multiple-choice or short-answer responses in which the answer comes right at the beginning, like your single letter.

Long explanations don't match that description. To shorten those for lower latency, ask Claude in the prompt to be concise, ideally with a limit on sentences or paragraphs, since those work better than word counts.